Staff at a marketing agency report that Claude seems to have vanished from their team chat since the company merged its Slack setup with a sister firm's. Noor, the administrator, wants to know whether the link between Slack and the organization was broken. For Claude in Slack, Anthropic's Compliance API logs both directions of that link. `slack_workspace_claimed` records a Slack workspace or Enterprise Grid organization being connected to the organization, and `slack_workspace_claim_revoked` records one being disconnected.

```
GET /v1/compliance/activities?activity_types[]=slack_workspace_claimed&activity_types[]=slack_workspace_claim_revoked
```

The same pair of types serves a Slack workspace and an Enterprise Grid organization alike, so Noor needs only one query whichever setup the agency now has. A `slack_workspace_claim_revoked` entry confirms that a disconnection took place.